**I can't find the method on `review.cases` that returns a flagged message's content. Which one is it in the Python SDK?**

Message reads live under `items`, next to `cases`. With Anthropic's Python SDK, the Safety Cases API (beta, part of the Compliance API) reads one flagged message like this:

```python
import anthropic

client = anthropic.Anthropic()

item = client.beta.compliance.review.items.retrieve("msg_01XFDUDYJgAACzvnptvVoYEL")

print(item.to_json())
```

The argument is the message's `item_id`, taken from the `transcripts` field of the Safety Case. Calling `item.to_json()` gives you the result as JSON, which is handy because messages expire and should be saved right away. On Claude Platform, the client gets a `flagged_messages:read` token from your CLI sign-in or federation settings, so unset `ANTHROPIC_API_KEY`, `ANTHROPIC_AUTH_TOKEN`, and any other variable that overrides it.